**Reference: three ways to log out of the `ant` CLI**

Knowing what a sign-in leaves behind makes the logout commands of `ant`, Claude Platform's command-line tool, easier to tell apart. Each sign-in is stored under a profile. `ant auth login` writes the credentials to `credentials/<profile>.json`, and a profile's first sign-in also creates `configs/<profile>.json`. The profile remembers its organization and workspace for later sign-ins.

**`ant auth logout`** removes the stored credentials of the active profile, the one that commands use when they name no profile. The organization and workspace stay with the profile, so signing in again returns to them. Logging out and back in is therefore no way to move elsewhere. For another organization or workspace, either change the profile's organization or workspace and sign in again, or use a new profile:

```bash
ant auth login --profile work   # creates the profile if it doesn't exist
```

**`ant auth logout --profile admin`** names the profile. After an admin session signed in under `admin` with the `org:admin` scope, you switch back to the earlier profile, for example with `ant profile activate default`, and the admin credential remains on disk. This command revokes that profile's tokens on the server and deletes the credential. Run it if your next admin session won't need the credential.

**`ant auth logout --all`** clears everything. It revokes the tokens on the server and removes every profile and credential, including the organization and workspace settings. It is also the way to end an admin session when you have no profile other than the one you signed in under, so that the admin profile doesn't remain active.